An Enterprise user who can run Cowork tasks on desktop but not on web or mobile may be waiting on an owner, because Enterprise plans offer web and mobile access to Claude Cowork only once an owner enables it. Team users have web and mobile access in beta, and Pro, Max, and Ultra users have it as well. On desktop, all five paid plans (Pro, Max, Ultra, Team, and Enterprise) include Claude Cowork.